**Q: I'd prefer to keep the region out of our code. We have Python and Java services calling Claude in Amazon Bedrock. Can both read it from the environment?**

Both can, under different rules. An SDK client for the `bedrock-mantle` endpoint takes its region from the value passed at creation or from the `AWS_REGION` environment variable. When neither is present, every SDK other than Java tries `AWS_DEFAULT_REGION`, which covers your Python service.

Java looks at the environment only when you build the client with `BedrockMantleBackend.fromEnv()`:

```java
AnthropicClient client = AnthropicOkHttpClient.builder()
    .backend(BedrockMantleBackend.fromEnv())
    .build();
```

That method relies on the default AWS Region provider chain, which additionally checks your AWS config file and EC2 instance metadata. Setting `AWS_REGION` and using `fromEnv()` in Java suits both services.